# Which field answers which question? A lookup guide for Managed Agents sessions on Amazon Bedrock

One call to Get Session (Amazon Bedrock), a beta Claude API endpoint at `GET /anthropic/v1/sessions/{session_id}`, returns a single Managed Agents session. The call takes two optional headers: the string `anthropic-version` and `anthropic-beta`, an array of `AnthropicBeta` values. The reference example sets them to `2026-10-21` and `managed-agents-2026-04-01`. This guide maps common questions to the fields of the example 200 response.

| Question | Where to look |
|---|---|
| What state is the session in? | `status`, for example `idle` |
| When was it created, updated or archived? | `created_at`, `updated_at`, `archived_at` |
| Which runtime is it tied to? | `environment_id`, a `bedrock-agentcore` runtime ARN in the example |
| How many tokens went in and out? | `usage.input_tokens`, `usage.output_tokens` |
| What did caching account for? | `usage.cache_read_input_tokens`, and `ephemeral_5m_input_tokens` and `ephemeral_1h_input_tokens` under `usage.cache_creation` |
| What is the list cost? | `usage.list_cost`, with a string `amount` and a `currency` such as `USD` |
| How often were web tools used? | `web_search_requests` and `web_fetch_requests` under `usage.server_tool_use` |
| Which skills are listed? | `agent.skills`, for example `{"path": "/opt/company-skills", "type": "sandbox_path"}` |
| What is the toolset's default policy? | `default_config` of the `agent_toolset_20260401` entry in `agent.tools`: enabled, with `always_ask` |

Time figures need a choice between two objects. Both `usage` and `stats` report `active_seconds`, but in the example only `stats` has `duration_seconds`.

The runtime ARN in the example is `arn:aws:bedrock-agentcore:us-east-1:111122223333:runtime/example-sandbox-a1b2c3d4e5`. It belongs to `environment_id`; the separate `resource_arn` field is `null` there.